Amara maintains an LLM gateway whose framework relabels provider validation failures: a `400` goes out to the client as a `422`, with the provider's wording left intact. Her architecture firm uses Claude Desktop on 3P, and she needs to know what this relabeling does when the provider rejects old thinking blocks.

On models with preserved thinking, the provider ties thinking blocks to the content before them and can reject a request when that content has changed. In Claude Desktop 18.19841.1 or later, a `422` that keeps the provider's message is handled well: the session removes the earlier thinking blocks, retries, and shows the user only the reply.

Earlier versions behave differently. There, a changed status code makes each later message in the conversation fail. The requirement for the gateway remains to forward the rejection unchanged, so Amara plans to turn the relabeling off.